A no-code app builder lets anyone add Claude-powered features, and all of those requests go out under the builder's single organization. Its CTO notes that nothing in a request says which customer caused it, so one customer's misuse could bring consequences for everyone.

User profiles, launched on October 20, 2026, address this. A user profile tells Anthropic which end customer each API request is for. For a platform, a gateway or a reseller of API access, a safety enforcement action can then apply to one end customer instead of the whole organization. The feature's endpoints are under `/v1/user_profiles`, and both the SDK and the `ant` CLI support them.

On October 21, 2026, profiles gained two fields, `enforcement_status` and `enforcement_actions`. Reading them shows the builder whether Anthropic has restricted or banned a particular customer.